**How to upscale a multi-segment QuickDesign video to 4K**

These steps follow the QuickDesign skill in the claude-plugins-community repository, which has Claude run the Topaz upscaler (`topaz-video-upscale`) a single time, on the finished video.

1. Check the price and the model's live details. Append `--fps60` to the cost command to see the 60fps price.

```bash
quickdesign cost topaz-video-upscale -d 24 -r 4k
quickdesign cost topaz-video-upscale -d 24 -r 4k --fps60
quickdesign video models | jq '.data[] | select(.slug=="topaz-video-upscale")'
```

2. Generate each segment at native resolution.

```bash
quickdesign video generate ... -o seg1.mp4
quickdesign video generate ... -o seg2.mp4
```

3. Join the segments. This concatenation (concat) is mux-only and loses no quality.

```bash
ffmpeg -f concat -safe 0 -i concat.txt -c copy final.mp4
```

4. Upscale the joined file once.

```bash
quickdesign video upscale ./final.mp4 \
  --provider topaz --resolution 4k -o ./final-4k.mp4 --wait
```

Step 4 must come after step 3. The skill gives two reasons against upscaling `seg1.mp4` and `seg2.mp4` separately: doing so wastes credits, and it can leave the segments at mismatched quality once they are joined.

Subtitles are not bound by such a rule. The skill says that subtitle post-processing may happen before the upscale or after it, since the order makes no difference.